# How to build a code-review agent on Claude Managed Agents in TypeScript

In Claude Managed Agents, an agent is a reusable, versioned configuration, and a session is one run of it inside an environment. The TypeScript SDK (`@anthropic-ai/sdk`) exposes both under the `client.beta` namespace.

**Step 1: define the agent.** Put the system prompt in the `system` field of `client.beta.agents.create`. Your own tools go in the `tools` array next to the built-in toolset, each as a `type: "custom"` entry with a name, a description, an input schema and a permission policy.

```typescript
const agent = await client.beta.agents.create({
  name: "Code Reviewer",
  model: "claude-opus-5-6",
  system: "You are a senior code reviewer.",
  tools: [
    {
      type: "agent_toolset_20260401",
      default_config: { enabled: true, permission_policy: { type: "auto" } },
      configs: [
        { name: "web_fetch", enabled: false },
        { name: "web_search", enabled: false },
      ],
    },
    {
      type: "custom",
      name: "run_tests",
      description: "Run the test suite",
      input_schema: {
        type: "object",
        properties: {
          test_path: { type: "string", description: "Path to test file" },
        },
        required: ["test_path"],
      },
      permission_policy: { type: "auto" },
    },
  ],
});
```

**Step 2: start a session with the code attached.** Here `environment` is an environment created earlier with `client.beta.environments.create`. The `title` labels the run, and `resources` brings in inputs such as a repository.

```typescript
const session = await client.beta.sessions.create({
  agent: { type: "agent", id: agent.id, version: agent.version },
  environment_id: environment.id,
  async_tools: { type: "enabled" },
  title: "Code review session",
  resources: [
    {
      type: "github_repository",
      url: "https://github.com/owner/repo",
      mount_path: "/workspace/repo",
      authorization_token: process.env.GITHUB_TOKEN,
      checkout: { type: "branch", name: "main" },
    },
  ],
});
```

The `github_repository` entry says which repository to use (`url`), where it appears for the agent (`mount_path`), which token authorizes access (`authorization_token`), and what to check out, which here is the `main` branch. Create the agent once during setup, store its ID, and reuse that ID for each later session.